**When the cached Claude Code status line example refreshes, does it just parse `git status`?**

No, it doesn't call `git status`. Once the cache file is missing or more than 5 seconds old, the status line script runs four other git commands. First, `git rev-parse --git-dir` checks whether the directory is a git repository. Next, `git branch --show-current` supplies the branch name. The number of staged files comes from counting the output lines of `git diff --cached --numstat`, and the number of modified files from counting the lines of `git diff --numstat`. In Bash:

```bash
if git rev-parse --git-dir > /dev/null 2>&1; then
    BRANCH=$(git branch --show-current 2>/dev/null)
    STAGED=$(git diff --cached --numstat 2>/dev/null | wc -l | tr -d ' ')
    MODIFIED=$(git diff --numstat 2>/dev/null | wc -l | tr -d ' ')
fi
```

The Python and Node.js versions run the same four commands.